**Surely screening many posts in one request takes a pricier Claude model and some special batch parameter?**

Anthropic's Python example of batch content moderation uses neither. It makes an ordinary `client.messages.create` call:

```python
response = client.messages.create(
    model="claude-haiku-4-5-20251001",
    max_tokens=2048,
    messages=[{"role": "user", "content": assessment_prompt}],
)
```

Here `assessment_prompt` is one string holding all the posts, the unsafe categories and the output instructions, so the batching lives in the prompt text. The Haiku model is selected for lower costs. The setting that was changed for batches is the token limit, raised to 2048, where the single-message example with category definitions uses 200. Longer responses might require a higher value still.